**Self-test: Anthropic's measurements of delegation and model choice**

In these items, an orchestrator is a Claude model that delegates work to subagents, and `low`, `medium` and `high` are effort levels.

**1.** On the internal defect-search benchmark, at which effort level did Claude Fable 5.2 alone save the most over Claude Fable 5.1 alone?
*Answer:* At `medium`, where it cost 37% less and scored 3.8 points higher. The largest score gain was at `high` (6.1 points, 21% less); `low` gave 3.6 points for 32% less.

**2.** True or false: on that benchmark, replacing Claude Opus 5.5 with Claude Fable 5.2 as orchestrator lifted the score.
*Answer:* False. The score stayed about the same and the cost rose 19%. Claude Fable 5.2 scored higher working alone, from `low` to `high`: 1.6 to 5.9 points over Claude Opus 5.5 alone at `high` for 1.5 to 2.4 times the cost, and 3.2 to 7.5 points higher than with Claude Sonnet 5.5 subagents for 2.2 to 3.4 times the cost.

**3.** Claude Opus 5.5 at `medium` received Claude Haiku 5.5 subagents and a short delegation prompt on an internal coding benchmark on Claude Managed Agents. What changed?
*Answer:* Cost per attempt fell 32%, and the pass rate fell about 4 percentage points (95% interval 1.3 to 7.1). Mixing `low` and `medium` without subagents would give about that result at that cost, so lower effort is the first comparison.

**4.** Why does routine work with a long cost tail need an accuracy test of its own?
*Answer:* The supporting result used an easy BrowseComp slice on earlier models and kept only problems the delegated configuration solved in every run. Measure this case first, for both accuracy and cost.